**I found a remote session in the Compliance API marked `pending` and asked for its messages, but got a 404. Was it deleted already?**

A 404 here doesn't point to deletion. Remote sessions run in the cloud, and `pending` means that the session is still being provisioned. It has no transcript at that stage, so its messages endpoint answers 404 until the session starts.

Treat this as an exception to the usual rule that a Compliance API 404 on a known ID means the content is gone. Leave the session ID in your queue and request its messages again once the session has started.